**How to plan around the wait tool**

With async tools in the Claude Messages API, a tool call can run on while the conversation proceeds. The wait tool is a `tools` entry that Claude calls to wait. These steps account for its effects on other features.

**Count it.** Token counting follows the same rules as a Messages request. Expect the total to include the wait tool, text added to results by the API, and any call that still reaches Claude after a compaction summary.

**Expect it under forced tool use.** Forcing works wherever the model and the thinking setting permit it, and the wait tool is among the tools that a forced choice can select.

**Protect the prompt cache during long waits.** A wait longer than the cache's lifetime loses the cache. Store the request that Claude answered with the wait call, then resend it with `max_tokens: 0` before the cache expires. In Python, with the stored request body as a dictionary:

```python
keep_warm_request = {**previous_request, "max_tokens": 0}
```

Not every request can use `max_tokens: 0`, so verify that yours qualifies before depending on this.

**Declare it early on a message thread.** Threads are supported with limits. A thread begins with a create request, and the continue requests that follow can't send `tools`, so the wait tool belongs on the create request.

**Check your other features.** Mid-conversation tool changes are supported alongside async tools. Server-side fallback works with limits. Inference hooks are available only to Claude Enterprise organizations.